# Troubleshooting: archiving a Claude API federation rule

These entries cover the beta Archive Federation Rule endpoint, `POST /v1/organizations/federation_rules/{federation_rule_id}/archive`. A federation rule is the workload identity federation object that mints OAuth access tokens for an external OIDC identity.

**The request is refused, and it carries an Admin API key.**
Admin API keys do not work on this endpoint. Replace the key with an OAuth access token that has the `org:admin` scope. Such a token comes from `ant auth login --scope org:admin` or from a workload identity federation rule.

**The token has `org:admin`, yet one particular rule cannot be archived.**
Look at that rule's `oauth_scope` field. An OAuth token can manage rules whose `oauth_scope` is `workspace:developer` or `workspace:inference`. A rule with any other scope may need a Console session.

**The response is HTTP 403.**
Inspect `error.details.error_code` in the response body. The Archive Federation Rule endpoint can return the code `sandbox_egress_restricted` with status 403. The general HTTP errors of the Claude API can also come back from this endpoint, as from any method, so check the code and do not assume it from the status.

**The rule is archived, but a workload still makes authenticated calls.**
This is expected behavior. Archiving halts token exchange through the rule right away, which means no new tokens are minted from it. A token that the workload obtained before the archive keeps working until its expiry.